# Troubleshooting: the Claude Code self-hosted runner won't start after a flag change

**Applies to:** the runner that executes Claude Code cloud sessions in a self-hosted environment, in public beta on Team and Enterprise plans.

**You enabled the Anthropic git proxy.** `--use-anthropic-git-proxy`, or `CLAUDE_RUNNER_USE_GIT_PROXY=1`, clones github.com repositories through Anthropic's git proxy in place of git auth that you manage, and it supersedes the rewrite flags. The runner refuses to start without `--capacity 1` and git 2.32 or later. Claude Code v2.1.267 or later is required too.

**The auto mode list value is invalid.** `--server-auto-mode-lists` (v2.1.295 or later) controls which classifier rule lists from the control plane may reach a session. It accepts `all`, `no-allow` (the default) or `none`, and any other value halts startup.

**A duration is over its cap.** Most duration flags have a maximum that keeps the timeout inside the runtime's 32-bit timer ceiling of roughly 24.85 days:

| Flag | Maximum |
| :- | :- |
| `--*-min` flags | 10080 minutes (7 days) |
| `--drain-grace-sec` | 604800 seconds (7 days) |
| `--drain-wait-sec` | 86400 seconds (24 hours) |
| `--session-stop-grace-sec`, `--post-session-hook-timeout-sec` | uncapped |

On the command line, an overrun fails startup with an error. In an environment variable, the runner clamps the value to the timer ceiling instead of rejecting it.

**The retirement timestamp is out of range.** `--retire-at` retires the runner at an absolute Unix timestamp in seconds, for infrastructure that kills it at a known time. The flag rejects values before 2001 or after the year 5138. `SELF_HOSTED_RUNNER_RETIRE_AT` ignores such values, so moving a bad timestamp into the variable doesn't fix it.

To check which flags your installed version supports, run:

```bash
claude self-hosted-runner --help
```